To let a Claude Managed Agents agent run MongoDB queries straight from its `bash` tool, Path B of the MongoDB Atlas cookbook uses a Docker image with `python3` and `pymongo` already installed. That image is kept in anthropics/claude-cookbooks, in the folder `managed_agents/mongodb_on_cma/self_hosted_sandbox/`. Someone looking for self-hosted sandbox examples that are not tied to MongoDB should go to claude-quickstarts instead, where `managed-agents/self-hosted-sandboxes` holds the general demos for Docker and for five cloud providers.